One notes file behind a beekeeping logbook assistant has swollen to an unwieldy size, and its developer had assumed Anthropic would enforce some limit. The assistant runs `claude-sonnet-5-6` with the Claude API's memory tool (`{"type": "memory_20250818", "name": "memory"}`), which lets Claude keep files between conversations.

That tool is client-side. Claude only asks for a file operation in a `tool_use` block, and the logbook's own code performs it against its own storage. Since the application does the work, the application's developer must build the protections:

* Validate every path in every command, so that something like `/memories/../../secrets.env` cannot escape `/memories`. In Python, `pathlib.Path.resolve()` and `relative_to()` help.
* Track file sizes and cap their growth.
* Consider limiting the characters `view` returns, letting Claude page onward with `view_range`.
* Periodically delete files that haven't been accessed for a long time.